# Review notes: correcting an internal CMEK summary

An engineer drafted four statements about customer-managed encryption keys (CMEK) for Claude. Each needed a correction.

**Draft: "After we revoke our key, nothing remains readable."**
Safety screening metadata stays readable after key revocation, because it is retained under Anthropic-managed encryption. It comes from Anthropic's automated safety scans, for example pattern identifiers and match indicators, and it isn't conversation content.

**Draft: "Anthropic keeps records outside our key only when a law forces it to."**
A legal duty to retain records, as with material reported to NCMEC under 18 U.S.C. § 2258A, is one of three narrow cases. The second is exigent risk of serious harm, such as imminent threats of violence, offensive cyberattacks, or CBRNE weapons development. The third is a violation of Section D.4 of Anthropic's Commercial Terms of Service, or equivalent terms in another applicable agreement with Anthropic. Specific records preserved in these cases are held under Anthropic-managed encryption.

**Draft: "A person always approves preservation."**
The statement needs its exception. A human reviewer's explicit decision is required outside of CSAM screening, and preservation outside of that screening follows Anthropic's retention policy for commercial data.

**Draft: "We would have no record that preservation happened."**
Every instance generates a corresponding Compliance API Activity Feed event. The reason code on the event conveys the purpose of the preservation.